Priya uses Claude Code in her terminal every day, and everything it does there happens under her own logins. Her company has now added Claude Tag, Anthropic's hosted Slack app, and she wants to know whose access is in play when she tags `@Claude` with a task.

The answer depends on where she tags it. Claude Code acts with the user's credentials, but a Claude Tag session takes its credentials from the kind of conversation. In a Slack channel, Claude acts with credentials of its own, service accounts that an admin provisions. In a one-to-one direct message, the session runs on Priya's own claude.ai account with the connectors she added to it. To run a task with the team's shared access, she tags Claude in the channel. To work with her own account, she opens a direct message.